The guest policy in Claude Tag sets what Claude does while a Slack guest is present. With type `restrict`, Claude doesn't answer while a guest is in the channel. This Python request applies it to a workspace through the Claude Tag API (beta, Claude Enterprise organizations only):

```python
client = anthropic.Anthropic()

workspace = client.beta.organization.claude_tag.slack_workspaces.update(
    "slws_011CZkZnWa7xPc3uJfZe5LgT",
    settings={"guest_policy": {"type": "restrict"}},
)

print(workspace.settings.guest_policy)
```

Changing the policy can end Claude's running sessions. A workspace change can do so in the channels that inherit it, and a channel change can do so in that channel.